**Three Claude applications, three units to limit**

A limit on Claude API work counts tokens, calls or seconds. Each unit has a *stop*, enforced from outside the model and hidden from it, and a *signal*, a count that the model sees and paces itself to but that nothing enforces. The hypothetical applications below each call for a different unit.

**A report writer whose drafts sprawl.** Replies run long, so tokens are the unit. The stop is `max_tokens`, which the API applies to a single response. It works as a backstop: with thinking on, it covers thinking and tool calls as well as text, so a low value can end a request before any answer is written. The signal is a task budget, one allowance counted across every request in the loop.

**A data-cleaning agent that keeps re-querying.** The danger here is a loop that never finishes, which points to calls. The application's code holds a cap on calls per task. Before the cap is reached, a last-call message tells the model that its next call is the final one, so it can answer.

**A help desk with a customer watching the screen.** Someone is waiting, so seconds matter. The code runs a task timeout, which the model cannot observe, and the model is shown the elapsed time as the signal.

The enforcer differs between the cases: the API handles `max_tokens`, whereas the call cap and the timeout are the application's own work. In all three cases, the stop and the signal do best when used together.